**Waiting for the beta label to come off**

Rafael's IT group rolls out features only after they leave beta, so he has held back ordinary chat and deeper file analysis from his company's third-party (3P) deployment of Claude Desktop.

Claude Desktop v1.21459.0 (2026-07-14) removed the Beta designation from two 3P keys. `chatTabEnabled` controls the Chat tab, and `chatAdvancedFileAnalysisEnabled` controls advanced file analysis. Both features became generally available with that release. Availability itself was unchanged, and both remain opt-in, so updating the app does not switch either one on. To offer them, Rafael has to opt in: he enables `chatTabEnabled` for the Chat tab and `chatAdvancedFileAnalysisEnabled` for advanced file analysis. If he leaves the keys alone, his users see no difference from this change.